**Troubleshooting: a self-hosted Managed Agents session can't find its files**

*Applies to:* Claude Managed Agents (beta) with one self-hosted sandbox per session, launched by a spawn script or an `ant beta:worker poll --on-work` handler.

**Symptom.** The agent's tools look for an input file or a repository checkout, and the working directory doesn't contain it.

**Cause 1: Nothing staged the files.** Self-hosted sandboxes receive no file mounts and no GitHub repository mounts from Anthropic. If your launch code never copies content in, add a staging step.

**Cause 2: The handler looked for file references on the work item.** A work item is what the poller claims from the environment's work queue. It tells you the session ID, but the session's metadata is not part of it. A script that searches the work item JSON for a session metadata key such as `input_file` is searching the wrong object. Use the ID to retrieve the session, then read `metadata` from the result:

```
GET /v1/sessions/{session_id}
```

**Cause 3: Staging finished too late.** The files have to be in the working directory before any tool runs. Check whether the download runs in the background while the worker is already executing tool calls. If so, reorder the launch so that staging completes first.

**Order of checks**

| Check | What to confirm |
| --- | --- |
| Staging code exists | Your script copies the files itself |
| Source of references | They come from the retrieved session's `metadata` |
| Destination | The files land in the working directory |
| Timing | The copy is complete before the first tool runs |